**Q: Why did one Google Workspace company get "Account creation is blocked" in Claude, while at mine people just end up on a free personal account?**

Both outcomes can come from the same cause: the person authenticates through SSO, but the login email differs from the SCIM-provisioned email, so Claude finds no matching provisioned account. What happens next depends on one setting. If organization creation is restricted, which is the recommended configuration, the person is blocked entirely and sees "Account creation is blocked". If it is not restricted, the person bypasses the organization and creates or lands on a free personal account instead of their provisioned seat. This mismatch occurs on Enterprise plans and Console organizations that use SCIM provisioning.